# Decision guide: how to share a Claude Code mod

A Claude Code mod is a plugin with a hooks module, a JavaScript or TypeScript file whose functions run when events happen (Claude Code v2.1.287 or later). Because it is a plugin, you set its version in the manifest, and the people who use it install and update it with the `/plugin` commands. The audience decides the distribution route.

| Who needs the mod | What to do |
| :- | :- |
| A few people | Send the plugin's directory or a `.zip` of it. This route needs no marketplace. |
| Your team | List the mod in your own marketplace, for example a private repository that has one directory for each plugin. |
| Your whole organization | Have an administrator install the organization's mods through managed settings. |
| Anyone | Make your marketplace's repository public, or submit the plugin to Anthropic's directory. |

Two rows carry details that can affect the choice. On the team route, you can register the marketplace in a repository's settings, which adds it for everyone who works in that repository. On the public route, Anthropic's directory accepts a mod only from a Verified organization, so an author outside one reaches the public by opening up the marketplace's repository.

Whichever row applies, validate first. In your shell, point the command at the mod's directory:

```bash
claude plugin validate ./first-mod
```

Check the manifest's `name` at this stage. Names reserved for Anthropic's own plugins, such as any that starts with `claude-`, make validation fail.